Saving a file that Claude generated with the code execution tool or a skill takes two steps. First, look in the Messages response that produced the file, find the `bash_code_execution_tool_result` content block, and read the `file_id` from it. Second, pass that ID to the Files API download call and write the result to disk. With the Python SDK, where `client` is an `anthropic.Anthropic()` instance, the second step uses `client.files.download` and `write_to_file`:

```python
file_content = client.files.download(file_id)
file_content.write_to_file("downloaded_file.txt")
```